To receive unbuffered fragments of a tool's input while Claude is still writing it, an application sends a streaming request to the Messages API with `eager_input_streaming` set to `true` on the user-defined tool. This works with any Claude model, because the Messages API carries the status Available across all models for the capability, which is named fine-grained tool streaming.